From 100 million downloads a month at the start of 2026 to more than 300 million: that was the growth Anthropic reported on April 22, 2026 for the SDKs of the Model Context Protocol (MCP). Other numbers from Anthropic that day were a directory of over 200 servers and millions of people using the protocol with Claude daily. Claude Cowork, Claude Managed Agents, and channels in Claude Code were named as recent Anthropic releases that MCP underpinned.